# Glossary for teams arriving at Claude Platform on AWS from Amazon Bedrock

Claude Platform on AWS is the Anthropic-operated way to reach the Claude API through an AWS account. These terms come up during a migration from Amazon Bedrock.

**`aws-external-anthropic`.** One string with two jobs. It is the service name used when signing requests with SigV4 (the AWS request-signing scheme), and it prefixes every IAM action of the platform in the form `aws-external-anthropic:<Action>`, such as `aws-external-anthropic:CreateInference`. Ordinary IAM policy syntax then allows or denies particular API operations on particular workspaces.

**Account-scoped action.** An action that applies to the account, so naming a workspace ARN for it does nothing. `aws-external-anthropic:ListWorkspaces` is one. Grant it in a separate Allow statement whose `Resource` is `"*"`.

**`GetBatchInference`.** The single action behind two read routes: batch metadata and batch results. A Deny on `aws-external-anthropic:GetBatchInference` closes both.

**Data processor.** The party that processes inference inputs and outputs. On Bedrock it is AWS, Anthropic keeps none of those inputs or outputs, and Anthropic's Zero Data Retention program has no application there. On Claude Platform on AWS, Anthropic processes inference data as an independent data processor.

**Covered Models.** Models, Claude Opus 5.6 among them, that carry a data retention requirement. The requirement applies on both platforms.

**Invoicing party.** AWS, before and after the migration.

**Billing channel.** The billing item that does change, going from native AWS service to AWS Marketplace.

**AWS commitment retirement.** Retained after the move, along with AWS IAM plus SigV4 as a way to authenticate.